A dashboard that counts "matching requests" from Claude API cache diagnostics can overcount if it includes turns on which no comparison was asked for. One code path might forget to attach the `diagnostics` object to the request. Another might be the start of a conversation, sending `previous_message_id: null`. Both produce the same response value as a true match, where nothing diverged before the last cache breakpoint. That shared value is `"diagnostics": null`, and it indicates matching requests only on turns that supplied an actual previous response `id`.